**Does reporting a tool error end the loop?**

*My agent on the Claude API loops while `stop_reason` is `tool_use`. I've assumed that once I return `is_error: true`, Claude gives up on that tool and answers the user, so I never added an exit condition for failures.*

That assumption isn't safe. A `tool_result` block with `is_error` set to `true` tells Claude that a client tool failed or that its call was invalid, and Claude might respond by trying the tool again. The retry arrives as a new `tool_use` block, which keeps your loop running. Put a limit on the number of retries your code allows: count the failed attempts, and stop once the count reaches the cap you chose for your application.